A podcast-transcript search tool has `httpx>=0.27` in its requirements. During the move to the `anthropic` Python SDK 1.x, its author switches her imports to `httpx2`, the maintained fork of `httpx` that the SDK now uses. She is about to duplicate the old line, add a 2 to the package name and keep the version number.

That copied specifier is wrong for the fork. `httpx2` has a version line of its own that starts at 2.0, so `>=0.27` refers to the numbering of a different package. The requirement should read:

```text
httpx2>=2.0
```

Alternatively, she can match the version that `anthropic` resolved. Running `pip index versions httpx2` shows the published releases. In either case, specifiers from the old `httpx` pin are never carried over.